A security administrator is at a terminal and wants a quick one-off test of the encryption key his organization configured with Anthropic. He has the key's ID and an API key, and no wish to write a program.

A single curl command against the Claude API's Validate External Key endpoint, in the beta organization API, does it. He sets `EXTERNAL_KEY_ID` to the External Key's ID and `ANTHROPIC_API_KEY` to his API key, then sends a POST with an empty body:

```bash
curl https://api.anthropic.com/v1/organizations/external_keys/$EXTERNAL_KEY_ID/validate \
    -X POST \
    -H 'Content-Length: 0' \
    -H 'anthropic-version: 2026-10-21' \
    -H "Authorization: Bearer $ANTHROPIC_API_KEY"
```

The API key travels as a bearer token in the `Authorization` header. Anthropic runs an encrypt/decrypt roundtrip against the key in his KMS (key management service), waits up to 30 seconds, and returns JSON whose `status` is `success` or `failure`.